**Amazon Bedrock Messages API: listed and unlisted models for compaction**

Amazon Bedrock supports on-demand compaction, the beta feature that summarizes a Claude conversation on the application's request, through its Messages API on fewer models than the Claude API does.

Listed: Claude Fable 5.1 and 5; Claude Mythos 5.1 and 5; Claude Opus 5.5, 5, 4.8 and 4.7; Claude Sonnet 5.5 and 5; Claude Haiku 5.5.

Not listed: Claude Fable 5.2, Claude Mythos 5.2, Claude Opus 5.6, Claude Opus 4.6, Claude Sonnet 5.6 and Claude Sonnet 4.6.